Drivers at a coffee chain's ordering kiosk won't wait, so the kiosk's backend asks Claude Opus 5 for quicker replies. A shared HTTP wrapper adds `fast-mode-2026-02-01` to every call. Moving to Claude Fable 5.2, the developer asks whether the wrapper has to be changed on the same day.

It doesn't. That beta header is what the research preview of fast mode on Claude Opus 5 needs. For Claude Fable 5.2 in Messages API requests on the Claude API, setting `speed: "fast"` is enough, and requests that still carry the header keep working. The wrapper can be cleaned up later, though calls that stay on Claude Opus 5 in fast mode need the header.

Claude Mythos 5.2 also supports fast mode in Messages API requests without the header. Claude Managed Agents is different: remove `speed: "fast"` there.